The made-up customer questions that Tomás gets for his bike shop's support bot sound too polished. His real customers write casually, and he has been rerunning generation and hoping for a sloppier one.

He is using the Claude Cookbook's Python notebook "Generate synthetic test data for your prompt template", which runs `claude-sonnet-5-5` and offers a direct way to steer. Along with a test case, Claude writes planning text: a plan, in `<planning>` tags, that describes realistic values for each template variable. Tomás can edit that text, for example so that it calls for a less formal customer query, and pass it back as the third argument of the notebook's helper:

```python
result = get_test_data(prompt_template, USER_EXAMPLES, planning_text)
```

`get_test_data` appends the plan to the prompt and tells Claude to follow it instead of writing a new one. Another realistic edit is asking for longer, more detailed documents.